**Q: To see whether another Claude model is quicker, can I just swap the model name and start the stopwatch?**

Treat the swap as a migration, even for a trial. Claude models can come with breaking changes, so apply the candidate's breaking changes before you time it. Do this in a test runner or behind a flag, so the model runs the way it would if you shipped it. Timings from an unadapted setup may not reflect what production would see.

You don't need to carry out a complete migration for every candidate. Save the full migration work for the one model you decide to move to after comparing seconds per completed task on your eval.